The `quote-build` skill in Anthropic's Claude for Manufacturing plugin spells out what two kinds of parameter change mean for a quote. A quantity change means setup re-amortizes across the new quantity. A material change means a new price at a new date, a new scrap allowance, and possibly a new routing. The skill notes that patching the total by hand loses these effects.